After a security scan reports an issue such as SQL injection, XSS or SSRF, a developer needs a way to validate the finding and a suggested fix. Curl commands built for validation, together with remediation suggestions for these and other issue types, come from Scan Triage, one of the four core skills in the NightVision plugin on the Claude plugin marketplace.